A kitchen-renovation estimator built on the Claude Messages API keeps the homeowner's budget in the first message of the chat. When the homeowner raises the budget, the developer's code overwrites that old message and resends the history along with Claude's earlier thinking blocks.

On Claude models with preserved thinking, this is risky: a request that edits earlier content can get a 400 error when it sends thinking blocks back. During a conversation on those models, the change belongs in a new message, and the earlier turns stay as they were:

```python
messages.append({
    "role": "user",
    "content": "The budget has changed. Plan for 30,000 instead of 22,000.",
})
```

Appending also suits prompt caching, which reuses prompt prefixes marked with `cache_control`. An edit invalidates the cached segment it touches and everything after it, while a new turn added to unchanged content leaves the cached segments reusable.